`/law-student:session <subject> <n>` and `/law-student:bar-prep-questions` both connect to the study plan in the law-student plugin of Anthropic's claude-for-legal repository. The session command writes its results to the plan's `session_history`, the log of completed sessions in `study-plan.yaml`. The bar-prep-questions skill reads the plan so that it knows which subject is scheduled for today.

```
/law-student:session <subject> <n>
/law-student:bar-prep-questions
```